**`Anthropic::Streaming` event classes (Anthropic Ruby SDK)**

The `Anthropic::Streaming` namespace holds event classes such as `TextEvent` and `ContentBlockStopEvent`, which a `MessageStream` from `client.messages.stream` yields in the Anthropic Ruby SDK. Iterate with `stream.each` and match them in a `case` statement. The event types documented for the SDK are only the ones it extends; they are not the full list of events that the API returns.

```ruby
stream.each do |event|
  case event
  when Anthropic::Streaming::TextEvent
    print(event.text)
  when Anthropic::Streaming::ContentBlockStopEvent
    print("\n\ncontent block finished accumulating #{event.content_block}")
  end
end
```